**Where the shape of a desktop action's input comes from**

Inputs such as `{"text": "Tab", "repeat": 4}` for a key press or `{"region": [100, 200, 400, 350]}` for a zoom follow a schema that your application never supplied. It is built into Claude's model and is fixed. For that reason the computer use tool in the Claude API is called a schema-less tool. With other tools you provide an input schema. With `computer_toolset_20260801` you provide none and write handlers that accept the inputs as they arrive. You can switch a member off through `configs`, but you can't change the schema.